# Pairing session: a first look at a Managed Agents webhook

Two developers are building a Python receiver for Claude Managed Agents webhooks, the signed HTTPS POSTs that Anthropic sends when a resource such as a session changes state. The newer developer has a captured delivery open.

**Junior:** The first key is `"type": "event"`. I'll write my `match` statement on that.

**Senior:** That value won't tell you what happened, because it is just `"event"`. The outer object is a wrapper with `type`, `id`, `created_at` and a nested `data` object. Open `data`.

**Junior:** There's a second `type` in here, `"session.status_idled"`, along with IDs for the session, the organization and the workspace.

**Senior:** That inner `data.type` is the one to branch on. The event kind and the resource IDs all live inside `data`.

**Junior:** I don't see the session's contents anywhere.

**Senior:** Payloads are thin, so you fetch the resource for its current state. Use the ID field named for the resource, which here is `data.session_id`, and skip `data.id`, since it's deprecated. After `client.beta.webhooks.unwrap()` has verified the signature and returned `event`, and after you've dropped any `event.id` you have already seen, the rest is short. `notify_user` is our own function.

```python
data = event.data
match data.type:
    case "session.status_idled":
        session = client.beta.sessions.retrieve(data.session_id)
        notify_user(session)

return "", 204
```

**Junior:** Is 204 required? Our other routes return 200.

**Senior:** Either works. Any 2xx status acknowledges the delivery, so keep whichever matches the codebase.

**Junior:** So the handler branches on `data.type`, fetches by the named ID, and answers with a 2xx.

**Senior:** Yes, those three steps, in that order.